Work that Claude has in progress in Slack may be cut off when the rule about guests changes. Running sessions can end in one channel if the change is made there, or in all inheriting channels if it's made on the workspace. The rule is the Claude Tag `guest_policy` setting, and its `restrict` type keeps Claude from answering while a Slack guest is in a channel. In Python:

```python
client = anthropic.Anthropic()

client.beta.organization.claude_tag.slack_workspaces.update(
    "slws_011CZkZnWa7xPc3uJfZe5LgT",
    settings={"guest_policy": {"type": "restrict"}},
)
```

The call uses the Claude Tag API, a beta restricted to Claude Enterprise organizations.